As long as a workflow run (one execution of an agent-written multi-agent program) has not ended, one piece of a Claude Managed Agents (beta) session stays on hold. It makes no difference whether the open run is actively running or sitting idle. The hold is no longer in effect during the turn where the agent reads the run's result, so that turn is able to trigger it. The piece in question is outcome evaluation, which concerns sessions in which you defined an outcome.